# Troubleshooting Admin API onboarding scripts

These entries cover scripts that manage a Claude Console organization with `client.beta.organization` in the Anthropic Python SDK.

**The Admin API can't be used from my account.**
Individual accounts don't have the Admin API. The Claude Cookbook's Admin API notebook (published August 26, 2026) expects a Claude Console organization where you hold `admin`, `owner`, or `primary_owner`. Check the credential as well, since a key scoped to a single workspace can't call these endpoints.

**Invites and workspaces work, but service accounts don't.**
Look at the credential's prefix. A value starting with `sk-ant-admin01-` is an Admin API key, created under Claude Console → Settings → Admin keys. That key type excludes service accounts and workload identity federation while covering everything else. For service accounts, switch to an OAuth token with the `org:admin` scope.

**Creating an invite returns a 400.**

```python
invite = client.beta.organization.invites.create(email=INVITE_EMAIL, role="user")
```

Compare the domain of `INVITE_EMAIL` with the organization's own. Some organizations restrict invites to their email domain and answer any other domain with a 400. Be careful when retrying with different addresses, because a successful call emails a real sign-up link. Success returns an invite with `id`, `email`, `role`, `status`, and `expires_at`.

**The invite succeeded, yet the person can't be found.**

```python
teammate = next(iter(client.beta.organization.users.list(email=INVITE_EMAIL)), None)
```

Getting `None` is expected while the invite's status is `pending`. Invited people join `users.list()` when they accept. Have the script skip the role change and the workspace membership step in that case, then run both again after acceptance.